**Which setups catch a broken header early**

Priya administers Claude Code for three teams. One calls the Claude API directly, one goes through the company's LLM gateway, and one uses Amazon Bedrock. She is writing a troubleshooting guide and wants to know which teams get an early warning when a pasted value contains a stray line break or an invisible character.

Claude Code checks request header values for characters that HTTP headers can't carry: line breaks, NUL bytes, and characters above `U+00FF`. It runs this check when it sends requests to the Claude API directly or through an LLM gateway. For those two teams, Claude Code stops the request before anything is sent and names the variable or setting to fix.

On a third-party cloud provider such as Amazon Bedrock, Claude Code doesn't run the check before sending. Priya's guide therefore tells the Bedrock team not to expect that early stop.